**Q: We have Schwab connected as custodian plus a portfolio platform. I assume Schwab's totals would miss accounts a household holds elsewhere?**

That's right. The portfolio-rebalance-review skill in Anthropic's Claude for Financial Advisors plugin notes that a custodian's figures cover only the accounts it holds, so a household with accounts elsewhere gets partial totals from it.

When several connected systems could supply holdings, the skill has Claude ask the advisor which is the household's book of record, meaning the one system to pull from. If a custodian such as Schwab is among the choices in that question, Claude is told to say what each system gives and to recommend neither. The choice stays with the advisor.